A choice list with 300 options, a form with 70 fields, or a schema keyword that MCP specification 2026-07-28 doesn't allow can each get an elicitation form refused in a cloud coding session. Elicitation is how a remote MCP server asks the person for input mid tool call. The ceilings in question, 256 options per choice and 64 fields per form, with only specification-approved field types, string formats, and keywords, are the form rules of Claude Code on the web (claude.ai/code).